`mongodb-atlas-stream-processing` is one of the seven skills in MongoDB (Self-Managed MCP), a plugin in the Claude marketplace. It manages MongoDB Atlas Stream Processing workflows, a name that its description shortens to ASP. The skill handles workspace provisioning, data source/sink connections, processor lifecycle operations, debugging diagnostics and tier sizing.